**How much Claude sees in a Fysigo account**

Only what the user can already see in the Fysigo app is visible to Claude, and a single sign-in to Fysigo is what the user performs. Both claims come from the Claude marketplace listing for the Fysigo plugin, which lets users aged 18 and over run a Fysigo coaching practice from Claude. The listing's wording on the login step is "You sign in to Fysigo once".